Franz-Josef Schrepf of OpusClip had, by September 2025, spec'd out a go-to-market (GTM) software stack covering revenue intelligence, sales engagement, data enrichment, signal providers, and CRM middleware. Anthropic's case study says the tools together would have cost six figures, taken months to roll out, and overlapped significantly between vendors. In October he started experimenting with Claude Code, which OpusClip's engineering team was already using but which no one had brought to the GTM side of the business.